"How fast could software really get through a pile of hundreds of millions of scanner alerts?" An infrastructure director asks this while staring at a queue her team will never finish by hand. One reported figure comes from Kai, a cybersecurity startup whose autonomous defense platform uses Claude as its analysis layer.

According to the Kai case study on claude.com, Kai used Claude to investigate and triage 250 million vulnerabilities surfaced by enterprise scanners in 20 hours. It eliminated 83% of them as benign. For the findings that were exploitable, it triggered auto-remediation, meaning fixes were started automatically. When she repeats the result to her team, she should keep all its parts together: 250 million vulnerabilities, 20 hours, 83% dismissed as benign, and automatic remediation triggered for the exploitable findings.